**Finding tagged requests, connector file counts and plugin IDs from Ruby**

How many tagged requests each user made appears in the analytics users report, an addition from 2026-12-18 in version 2.23.0 of the Anthropic Ruby SDK. Counts of files uploaded and downloaded through connectors were added to user analytics in that release as well. The IDs of plugins came two days before, on 2026-12-16 in 2.22.0, as part of organization plugin analytics.